Why would a pooled Claude API credit climb from $260 USD to $360 USD a month after a seat was added, instead of right away? The amount is set by whichever seats exist when a billing month begins. With three Standard and two Premium seats, that figure is $260 USD, and one extra Premium seat counts toward the following month's credit. Claude Team plans calculate every monthly credit this way.